The Prior Authorization Review Skill is a Claude Code skill published in Anthropic's GitHub repository anthropics/healthcare. It is aimed at health insurance payer organizations: Medicare Advantage, Commercial and Medicaid MCOs. The skill takes in prior authorization (PA) requests submitted by healthcare providers, validates medical necessity against coverage policies and produces recommendations. Those recommendations are drafts only. Appropriate professionals must review and confirm them before they become decisions, and the payer organization remains fully responsible for every final authorization decision.